A persona played by Claude will face many different situations, and it should stay in role through all of them. Writing out the situations that come up commonly, each with its expected response, and placing that list in the prompt in effect "trains" Claude to cope with this variety. Among the techniques for keeping Claude in character, this one is known as preparing Claude for possible scenarios.